**How a token finds its server**

Halfway through a research-lab assistant, a developer starts writing glue code to decide which saved token accompanies which tool server.

For MCP servers, vaults in Claude Managed Agents (beta, header `managed-agents-2026-04-01`) make that code unnecessary. A vault holds one end user's credentials, which fall into two categories:

- **MCP credentials**, of type `mcp_oauth`, `static_bearer` or `wag`
- **Environment variables**, of type `environment_variable`, not yet supported with self-hosted sandboxes

Every MCP credential is keyed by its `mcp_server_url`. At session runtime, when the agent connects to a server at that URL, the token is injected automatically. A credential registered for `https://mcp.slack.com/mcp` is used when the agent connects there, and one for `https://mcp.linear.app/mcp` when it connects to Linear. Services that read a secret from an environment variable, such as CLIs and SDKs, belong in the second category.